A person who writes to Claude in Italian gets a conversation in Italian, even when the app's menus are displayed in Japanese. Claude follows the language that the user uses in the chat, and any language is allowed there. The "Language" setting on web and desktop changes the display language without narrowing that freedom.